Two firms each own exactly half of a joint venture whose engineers want to contribute to Claude for Legal, and a corporate associate must work out whether either owner counts as being in charge of it. This matters because the project's Individual Contributor License Agreement v2.2 treats a contributing entity and those linked to it by control as a single Contributor. The agreement defines "control" in three alternative ways: (i) the power, direct or indirect, to cause the direction or management of the entity, whether by contract or otherwise; (ii) ownership of fifty percent (50%) or more of the outstanding shares; or (iii) beneficial ownership of the entity. A stake of exactly half the outstanding shares meets the second test, since the threshold is fifty percent or more.